Three.js 3D Viewer is a plugin with its own listing in the Claude marketplace, at claude.com/marketplace/plugins/threejs-3d-viewer. The listing sums it up in one line: "Demo 3D viewer that renders interactive 3D scenes and models using Three.js". It is presented as a demo, and the Three.js in its name is the JavaScript graphics library that it uses for rendering.